**Q: I'm on a Claude Team plan. A coworker shared a skill with me and I don't need it anymore. Also, how do I get the skills our company published?**

A skill is a package of specialized knowledge and workflows for Claude. On Team and Enterprise plans, one that a colleague shared with you directly sits under Shared with you in Customize > Skills. You can toggle it off at any time or delete it from your list entirely.

Organization skills are installed from the directory:

1. In Cowork, click "Customize" in the left sidebar ("Explore" if you have the new look).
2. Click the "+" button to open the directory.
3. Click the Skills tab.
4. Find the skill and click "Install."